**Q: If I pull `Mail.Send` from the connector app for our tenant, who is affected? Also, do I have to be a Global Administrator?**

Two groups are affected. Revoking a write scope for the tenant on the **M365 MCP Server for Claude** app turns off the matching write actions for users of the remote Microsoft 365 connector in Claude Desktop on 3P, and also for claude.ai users in the same tenant. Both products share that connector app, so the change reaches both.

The task requires the Cloud Application Administrator or the Application Administrator role in Microsoft Entra, so either of those roles is enough to revoke `Mail.Send` or any other write scope.